Unsure which Model Context Protocol (MCP) repository a security finding should be filed against? That question, like any other security question that does not itself amount to a vulnerability report, has its own destination apart from the private advisory process used for reports. Ask it in `#security-ig`, the channel of the MCP Security Interest Group.